**Typing exercise: a TypeScript interface that survives new values**

The Compliance API, available to Claude Enterprise organizations, lists cloud sessions at `GET /v1/compliance/apps/sessions/remote`. A first attempt at types might declare `status` and `product_surface` as closed unions and throw on anything else. New statuses and product surfaces keep shipping, so the safer version treats both as open strings.

```typescript
interface RemoteSession {
  id: string;
  status: string;
  product_surface: string | null;
  claude_project_id: string | null;
  [field: string]: unknown; // unexpected fields are ignored
}

function hasTranscriptYet(s: RemoteSession): boolean {
  return s.status !== "pending";
}
```

`status` currently takes five values: `pending`, `active`, `paused`, `archived` and `failed`. No value stands for deletion, because deleted sessions are never returned. The helper singles out `pending`: such a session is still being provisioned and has no transcript, so `GET /v1/compliance/apps/sessions/remote/{session_id}/messages` answers 404 until provisioning completes. An unfamiliar status passes through untouched.

`product_surface` identifies the creating product and may be `null`. The known values are `claude_tag` for Claude Tag sessions started in Slack, `claude_projects` for the new projects experience, and `cowork_remote` for Cowork in the cloud. That last value spans sessions begun on claude.ai web or mobile, cloud runs of Cowork scheduled tasks, and sessions that a chat in the unified Claude experience continues in.

`claude_project_id` is nullable as well. When set, it has the prefix `claude_proj_` for a claude.ai project or `chan_` in the new projects experience. Code should not render `null` as "never in a project", since a session that outlives its deleted project in the new projects experience can also show `null`.